**`thinking.block_binding` through middleware**

`thinking.block_binding` holds the caller's choice of what the Claude API does with a replayed `thinking` block whose earlier history changed (beta `thinking-binding-controls-2026-08-01`). A library, proxy or gateway should forward it unchanged, along with the caller's `anthropic-beta` values, and hand `input_transformations` back. An options schema that rejects unknown keys prevents a caller from selecting `"drop_block"`. Anything the middleware rewrites is an edit that its users can neither see nor fix.